**Q: When Claude works in a Code session in Claude Desktop, I'd like its file reading to stay within the project. Does Claude for Government have a switch for that?**

Yes, the **Block reads outside workspace folders** setting, found under Sessions and access. Claude for Government release 2026.09.25.1 added it. The setting stops Claude's file tools in a Claude Desktop Code session from reading outside two places: the session's project folder and the Allowed workspace folders. The boundary is therefore wider than the project alone, so review your Allowed workspace folders list as well when you turn the setting on.